Home renovation projects last months, and a contractor's planning assistant keeps one conversation per job, replaying the stored turns on each call. Those turns record price lookups against a supplier server labeled `localhost:8080`. The PHP team wants jobs in progress to continue on Claude Opus 5.6, which rejects that label under the MCP connector.

A running conversation needs the rename in three places. Two match the fix for new conversations: `mcp_servers` (`mcpServers` in PHP and Java) and `tools`. The third is the history. Each `mcp_tool_use` block that gets sent back carries a `server_name` (`serverName` in PHP and Java, `ServerName` in C# and Go), and that value must change to the new name too.

This step carries a warning. Rewriting `server_name` in stored blocks edits earlier turns, so the team might need to drop the failing blocks for the conversation to proceed.